Keeping the Video SDK secret out of client-side code is a firm requirement for apps built on the Zoom Video SDK UI Toolkit. The JWT token that the toolkit uses to join a session has to be produced on the server, where the secret stays. This instruction appears in the `ui-toolkit/web` skill of the partner-built Zoom plugin (anthropics/knowledge-work-plugins), which also counts server-side JWT generation among the toolkit's prerequisites.